**Q: Reviewing a teammate's PHP handler for Claude Managed Agents. It runs our deploy function the moment an `agent.custom_tool_use` event shows up. Is a check missing?**

Yes. An `agent.custom_tool_use` event is the agent asking your code to run one of your own tools, and its `evaluated_permission` field decides what your code may do with that request. The handler has to read that field before anything else.

When the value is `ask`, the call must be confirmed first, and the deploy function runs only after that confirmation. When the value is `deny`, the function must not run, and the handler must not send a `user.custom_tool_result` for that call either. As written, your teammate's code would deploy on calls that were unconfirmed or denied, so ask for a branch on `evaluated_permission` ahead of the function call.